**A shared workstation and one person's grant**

Two researchers share a Windows workstation. One wants her sandboxed agent to use the toolchains in her profile, and she assumes that only her own sessions, with her own settings, would see them.

That assumption is wrong for the Anthropic Sandbox Runtime (srt) Windows alpha. Its profile read grant gives read and execute access on listed profile directories to the sandbox group, and it is neither per session nor per user. Once she has granted it, any sandboxed session on the machine can read those directories of her profile, whatever that session's own configuration says. That includes a session her colleague starts.

The access lasts until the grant is removed, which she can do with `profile forget` or `forgetWindowsProfileRead()`. With no grant recorded, a session runs exactly as it would without the feature.